**`TodoWrite` tool input in the TypeScript Agent SDK**

`TodoWrite` creates and manages a structured task list for tracking progress. Its input type, `TodoWriteInput`, has one field: a `todos` array. Every item carries a `content` string, an `activeForm` string, and a `status` of `"pending"`, `"in_progress"` or `"completed"`.

```typescript
type TodoWriteInput = {
  todos: Array<{
    content: string;
    status: "pending" | "in_progress" | "completed";
    activeForm: string;
  }>;
};
```

From SDK v0.3.268, task-tracking tools are available by default only on Claude Opus 4.7, Claude Sonnet 4.6, Claude Haiku 4.5 and earlier models. Where they are available, Claude Code provides `TodoWrite` when `CLAUDE_CODE_ENABLE_TASKS=0` is set.